Your `safeguards_storage` can end up unattached because of a different field in the same request: a failed check changes nothing at all, and the Admin API answers with a 400. In the Enterprise Frontier Safeguards beta, most such failures on a customer-owned bucket (External Storage) are solved by correcting what the check's `message` says and resending. Two go to your Anthropic account team: an `already_registered` check, and an error stating that storage can't be attached for transcripts yet. `transcripts_support` is treated separately. All of this describes an attach request whose refused bucket is in `transcripts_storage`.